**`api.anthropic.com` stays an exit under host limits**

`api.anthropic.com` can carry data out of a self-hosted Claude Managed Agents (beta) sandbox that is allowed to reach it. Code running in the sandbox may call the Claude API using its own Developer API key. From there it can use features that contact other servers, and the MCP connector is one example. The `cma-sandboxes` Helm chart for Kubernetes doesn't stop this, as it restricts which hosts are reachable rather than what goes to them.